Halfway through a data migration, Omar hits his usage limit in Claude Code. His company buys Claude Enterprise through AWS Marketplace, and his usual workaround is to hunt down the admin in chat and explain what he needs.

There is a command for the request. Claude Code 2.1.248 (August 27, 2026) added `/usage-credits` for three kinds of organization: Enterprise organizations billed through AWS Marketplace, self-serve Enterprise, and Enterprise trials. Members of those organizations use it to ask their admin for a higher usage limit.

Omar types the command at the prompt:

```
/usage-credits
```

This is a request to the admin, so the command is not a way for Omar to raise the limit himself. A colleague at a company on an Enterprise trial or on self-serve Enterprise could use it the same way.